**First time adding a Git host to self-hosted Claude Managed Agents. What's the full procedure?**

There are four steps, and two of them are conditional:

1. In the settings file, list the host in `git.allowed_hostnames` and the pushable branches in `git.allowed_push_refs`.
2. If the hostname resolves to a private address and you control its DNS records, also add it to `git.private_hostnames` without a port. If someone else controls the records, use the host's IP address in step 1 and in repository URLs.
3. If the host uses a private certificate authority, trust that authority.
4. Apply the change.

Agents can force push to any branch you allow, which can erase its history. Only the Git host can block that, so protect important branches there.